**Q: What does Claude for Legal offer for open source licenses and for the IP language in a contract?**

Each has its own agent in the `ip-legal` plugin of Anthropic's Claude for Legal repository. The OSS Compliance Checker, where OSS refers to open source software, classifies open source licenses against your deployment model. The IP Clause Reviewer covers contract language on intellectual property, reviewing assignment, ownership, license grants, warranties and indemnities.

```
/ip-legal:oss-review
/ip-legal:ip-clause-review
```

Run `oss-review` for the license classification and `ip-clause-review` for the clauses. Both return drafts for attorney review, which are meant to make a lawyer's review faster and do not replace it.